# Version Numbers of the Zoom Video SDK Unity Wrapper

The Zoom plugin is a partner-built Claude plugin in the GitHub repository anthropics/knowledge-work-plugins, made for planning, building and debugging Zoom integrations. Its video-sdk skill includes a reference file titled "Unity Versioning and Compatibility", stored at `partner-built/zoom-plugin/skills/video-sdk/unity/references/versioning-and-compatibility.md`. The file describes how the Unity wrapper for the Zoom Video SDK relates to the native SDKs for Android, iOS and macOS.

Under the heading "Package evidence", the reference records the wrapper package as `unity-zoom-video-sdk-0.0.2-beta.zip`. Inside that archive is the wrapper bundle, `ZoomVideoSDK.unitypackage`. The version, `0.0.2-beta`, is part of the archive's file name, while the bundle's file name carries no version.

That number belongs to a sequence of its own. According to the plugin's compatibility notes, the Unity wrapper is versioned independently from the native Android, iOS and macOS SDK streams, where a stream means the series of releases for one platform. A developer therefore cannot expect the wrapper's number to match the number of a native release.

Independent numbering does not mean that the wrapper is level with the native SDKs. Among the "Contradictions or drift to watch", the Zoom plugin's reference states that the wrapper release, `0.0.2-beta`, is "substantially behind" the native 2.5.0 package family. Two separate points are being made: the wrapper and the native SDKs follow different version streams, and the recorded wrapper release lags the native 2.5.0 packages by a margin that the reference calls substantial.